**How a plugin runs in Claude Code**

In Claude Code, a Claude plugin runs in full on the user's computer. That includes four kinds of components: skills, sub-agents, hooks, and MCP servers (servers that use the open MCP standard). This differs from Claude chat, where a plugin's hooks, sub-agents, and local MCP servers do not run.